The waiting-room screen of a veterinary clinic's aftercare-note writer has two lights, "working" and "done". The tool runs on Claude Managed Agents, and its developer finds jobs that fit neither light.

Each job is a session, meaning a running instance of an agent inside an environment (the template from which its container is provisioned). A session's `status` field always holds one of four values, so two lights are too few. `running` means the agent is actively working. `idle` means it has stopped and awaits input, with `stop_reason` giving more information. `rescheduling` follows a retryable error, while the session waits to be picked up again. `terminated` is the irreversible end, reached either on completion or through an unrecoverable error, so the developer fetches the session to tell those apart.

No error status exists. Errors arrive as `session.error` events in the stream.